To save effort, the maker of a Claude-powered board-game rules referee lets one long coding session do everything: read failing conversations, edit the prompt, rerun the eval. Transcript text piles up in that session, and some of it came from cases meant to be held back.

Eval hill-climbing (`/claude-api hillclimb`) splits the job. In a round that needs analysis, the outer session spawns one fresh analyzer subagent through the Claude Code Task tool and gives it only train-split material, the cases designated for study. Because the subagent is new each round, transcript content never accumulates in the outer session's context. The outer session reads no transcripts itself and sees only scores when choosing changes. This separation is the data-isolation guarantee: whatever proposes changes never sees anything but train, so the held-out test set cannot leak into a proposal.